**I assumed cached tokens on Claude were free and so not reported anywhere. Wrong?**

Wrong on both counts. The Claude API reports them in `usage.cache_read_input_tokens`, which counts the tokens served from the prompt cache on the current request. They are billed, at a discounted cache-read price that differs from model to model, so don't hard-code one rate for every model in a cost estimate.

The field also works as a health signal. In a multi-turn loop where caching is working, each request reads the entire prior prefix, meaning everything accumulated up to the previous turn. The value should therefore grow turn over turn as the conversation lengthens. When the prefix breaks, reads collapse, often to zero, while the requests themselves continue to succeed.